An order-tracking site needs to know who the customer is and what their email address is, and later decides it also wants their name. With Sign in with Claude, a Claude Platform beta, the first need is met by `openid email`, which the customer sees on Claude's approval page as **Confirm your identity** and **Share your email address**. The name takes one more word, `profile`. All of them go in the space-separated `scope` parameter, and the customer isn't asked for an organization when approving these scopes.